A bookshop owner is chatting with Claude about her December plans and realizes she needs a sign for the holiday window. She would like to make it right there, in the same chat, and adjust the result herself afterward.

A beta feature that Anthropic announced on September 16, 2026 covers this. A user can ask Claude for a design, a deck, or a document in any conversation, so she can type her request for the sign into the chat she already has open. The Artifacts tab is a second place to start such a request. Once the piece exists, there are two ways to change it: she can ask Claude to make the edit, or she can edit it directly. The Design, Slides, and Docs templates behind the feature are in beta on paid plans.